`client.beta().sessions().threads()` is the Anthropic Rust SDK's beta accessor for the threads of a Managed Agents session. It has three methods and nothing to create, update or delete a thread. `retrieve` calls `GET /v1/sessions/{session_id}/threads/{thread_id}`, `list` calls `GET /v1/sessions/{session_id}/threads`, and `archive` calls `POST /v1/sessions/{session_id}/threads/{thread_id}/archive`. The comments below give each method's parameter type and the type that awaiting it returns.

```rust
// ThreadRetrieveParams -> BetaManagedAgentsSessionThread
client.beta().sessions().threads().retrieve(retrieve_params).await
// ThreadListParams -> Page<BetaManagedAgentsSessionThread>
client.beta().sessions().threads().list(list_params).await
// ThreadArchiveParams -> BetaManagedAgentsSessionThread
client.beta().sessions().threads().archive(archive_params).await
```